Capping Claude Code spending for a whole organization, for a group, or for one user is possible with limits that run by the day, the week, or the month. Anthropic calls this function spend caps. It was described on June 29, 2026 as one of the things handled by the company's self-hosted control plane, the Claude apps gateway.